Kling 3 Pro should not be used for spoken-script UGC (user-generated-content-style video in which someone speaks a script), according to the QuickDesign skill for @quickdesign/cli. The skill gives two reasons: Kling's text-to-speech is weaker than Seedance's native voice, and Kling 3 Pro has no `--reference-audio` continuity. For talking-avatar work, the skill's instruction is always to start with Seedance R2V, the Seedance 2.0 reference-to-video model.